The testdino-manual-tests skill, part of the TestDino plugin for working with manual QA test cases and suites, opens its preferred flow with a conditional step. It tells Claude to call the TestDino `health` tool if the `projectId` is not known. The plugin's README says that calling `health` should return the user's identity, connector scope, and the `projectId` values that can be used in follow-up prompts.